**The `verify` skill in claude-for-msft-365-install**

`verify` is a skill in the claude-for-msft-365-install plugin, which lives in Anthropic's anthropics/financial-services GitHub repository. It checks changes to the plugin's admin scripts and commands by driving them against an isolated fake `$HOME`. The skill describes the plugin as "admin CLI tooling", not an app: nothing has to be built and no server has to be booted. Its surface is the terminal, with `scripts/*.sh` on macOS and `scripts/*.ps1` on Windows.